Four conditions gate the no-gap change on Docker Compose, the procedure in which a Claude Enterprise MCP tunnel host starts a second Compose project before it stops the first:

1. The tunnel has not reached its tunnel client limit.
2. The only services in `docker-compose.yaml` are `setup`, `mcp-proxy`, and `tunnel-client`.
3. `docker-compose.yaml` contains no `name`, `networks`, `ports`, `container_name`, or named volume.
4. The MCP servers do not use the Docker network of the first project, since the second project receives a network of its own.

Every one of the four must be true. When any is false, use the standard deploy and accept its gap in service.